For months, an agency's operations lead, Beatriz, has added one more service login for Claude whenever a new client arrived. Today the script that has always worked answers with HTTP 400, although the request looks like all the earlier ones.

Each login is a credential, a secret that a Claude Tag Bundle holds for an outside service. Her script adds them through the beta Create Bundle Credential endpoint, `POST /v1/organizations/claude_tag/bundles/{bundle_id}/credentials`. The field `error.details.error_code` now holds `credential_limit_exceeded`, which means that the Bundle already holds as many credentials as it can. The hosts and the secret in the request are not what this code reports, so resending it to the same full Bundle does not address the cause. Only a create request returns `credential_limit_exceeded`, so she needs to handle it only in the code that adds credentials.